Two teammates on a travel startup wrote their Claude calls differently. Olu passes plain sentences, while Greta wraps every sentence in a list of objects, and they argued over whether one style sends something different to the model.

For simple text, the Claude Messages API treats them the same. A message's `content` may be a single string or an array of content blocks, where each block has a specific `type`. The string form is shorthand for an array holding one block of type `"text"`, so these two messages are equivalent:

```json
{"role": "user", "content": "Hello, Claude"}
```

```json
{"role": "user", "content": [{"type": "text", "text": "Hello, Claude"}]}
```

Olu's shorthand is fine for plain text. Greta's array form is the one to use when a message holds another block type, such as `"image"`, or a block-level field such as `cache_control`.